# Troubleshooting: on-call handoff briefs in Claude Cowork

**The Engineering plugin isn't available to me.**
If an admin manages plugins and this one has not been made available yet, skip it. Its skills, such as `/standup`, are a starting point already structured to summarize a shift from the alert stream, but a handoff prompt typed into Claude Cowork works without them.

**Pages, escalations or deploys are missing from the brief.**
Check two things. First, open Customize → Connectors in Cowork, where you link it to your systems and where access is set up under permissions that you control. PagerDuty supplies each page from the shift along with ack time, resolution and the alert behind it. Slack supplies the incident channels and #support-escalations. GitHub, which is optional, supplies the shift's production deploys with their change summaries. Second, reread your prompt: it should name pages, customer-support escalations and deploys individually so that none of them falls between systems.

**The brief is hard to triage from.**
Specify the fields you want for every item, namely status, cause and what the next on-call should watch. The brief comes back organized that way.

**The next engineer never saw it.**
State the destinations in the prompt. Ask Cowork to write the brief to the on-call folder for the record and to post it to #oncall for visibility.

**Something I was monitoring last week vanished.**
Put the previous rotation's brief in the working folder. Cowork uses it as context, and anything labeled "monitoring" there is carried into the new handoff.